# Four Platform Clients for the commerce-agents ShoppingAgent, Compared

The deployment guide of anthropics/commerce-agents moves the Messages API `ShoppingAgent` off the Anthropic API by handing it a different client object. The four targets differ in class, credentials and the form of the `memory_model` id, the config field that names the memory model.

| Target | Client class | Credentials | `memory_model` in the guide's example |
|---|---|---|---|
| GCP Vertex AI | `AsyncAnthropicVertex` | Application Default Credentials | `claude-haiku-4-5@20251001` |
| AWS Bedrock, Mantle endpoint | `AsyncAnthropicBedrockMantle` | Standard AWS credential chain | `anthropic.claude-haiku-4-5` |
| Microsoft Foundry | `AsyncAnthropicFoundry` | Azure API key, or `azure_ad_token_provider=` for Entra ID | `claude-haiku-4-5` |
| In-house gateway | `AsyncAnthropic` | `auth_token` | not set |

The constructors look like this:

```python
from anthropic import (
    AsyncAnthropic,
    AsyncAnthropicBedrockMantle,
    AsyncAnthropicFoundry,
    AsyncAnthropicVertex,
)

AsyncAnthropicVertex(project_id="your-project", region="global")
AsyncAnthropicBedrockMantle(aws_region="us-east-1")
AsyncAnthropicFoundry(resource="your-resource", api_key="your-azure-key")
AsyncAnthropic(base_url="https://llm-gateway.internal.example", auth_token="your-token")
```

Vertex is the target for which the guide gives an extra install command, `pip install "anthropic[vertex]"`, and its client takes a project id and a region. The Mantle client takes a region and works with model ids prefixed `anthropic.`. It is also the newest of the four classes: the repository's packages declare `anthropic>=0.91` because that release adds `AsyncAnthropicBedrockMantle`.

Foundry identifies the target by resource name and offers two ways to authenticate, a key passed as `api_key` or an Entra ID token provider. The gateway case needs no platform class, since the ordinary `AsyncAnthropic` accepts a `base_url` and an `auth_token`. Its condition falls on the gateway, which must serve `/v1/messages` with SSE (server-sent events) streaming.